**Auto mode without leftover permission prompts in Claude Code**

Auto mode removes Claude Code's routine prompts, but some calls can still fall back to asking you. To begin every session in auto mode and have those remaining calls refused, write `{"permissions": {"defaultMode": "auto", "denyInsteadOfPrompting": true}}` in your user settings file, `~/.claude/settings.json`. The two keys are `permissions.defaultMode` and `permissions.denyInsteadOfPrompting`, and the latter is available starting with Claude Code v2.1.319.